A developer adapting an earnings report workflow to his firm's templates wants to see real examples of how revenue, share prices and company size get cited.

The earnings-preview-single skill, in the S&P Global partner plugin in Anthropic's anthropics/financial-services repository, gives appendix examples that cite three S&P Capital IQ MCP functions, the tool calls that return the data. They use Walmart's ticker:

```
S&P Capital IQ — get_financial_line_item_from_identifiers(identifier='WMT', line_item='revenue', period_type='quarterly', period='Q3 FY2026')
S&P Capital IQ — get_prices_from_identifiers(identifier='WMT', periodicity='day')
S&P Capital IQ — get_capitalization_from_identifiers(identifier='WMT', capitalization='market_cap')
```

The first function, `get_financial_line_item_from_identifiers`, also appears with `line_item='diluted_eps'` for diluted earnings per share, again with `period_type='quarterly'`. The second, `get_prices_from_identifiers`, is cited for prices with `periodicity='day'`. The third, `get_capitalization_from_identifiers`, is cited for market cap. Each citation shows the parameters that apply to that particular function.